# Design note: rolling out shared-developer billing on Claude apps gateway

**Goal.** In a Claude apps gateway deployment on AWS, Amazon Bedrock spend is split by team through application inference profiles, one gateway model id per team and model. Developers who serve two teams get a pair group in the identity provider, such as `team-platform-and-data`, and a matching policy at the top of `managed.policies` in `gateway.yaml` that allows both teams' ids.

**The pair policy must be complete.** Under default matching, a developer receives only the first policy that fits. Whoever writes the pair policy should therefore read both single-team policies and copy across whatever they set beyond `availableModels`.

**Team attribution and spend limits are separate.** The id passed to `claude --model` determines which profile AWS bills. The gateway's own spend limits follow the developer instead: one total and one cap per period across all ids. Unless configured otherwise, that cap is the lowest among the developer's groups.

**Plan a per-user cap.** Where the two teams' caps differ, the stricter one could halt work done for the other team. Setting a per-user cap for the shared developer prevents that, so it belongs in the rollout steps for the pair group.

**Load testing needs no model traffic.** To load test the gateway, use its load-test mode, which makes no calls to a model provider.

**Reference deployments.** The ECS Fargate and EKS walkthrough for the gateway is a working example for customer-managed infrastructure, not a supported production deployment. For further starting points, AWS keeps samples that span various customer environments at https://github.com/aws-samples/anthropic-on-aws/tree/main/claude-apps-gateway.